Zeros appear in the per-customer metering of a white-label survey-analysis product. Each time a long analyst chat is condensed, the code reads `usage.input_tokens` and `usage.output_tokens` and records nothing consumed.

The counts are in a different field. In Anthropic's example response for on-demand compaction (Claude API beta, header `compact-2026-09-04`, model `claude-opus-5-6`), the usage object looks like this:

```json
"usage": {
  "input_tokens": 0,
  "output_tokens": 0,
  "iterations": [{ "type": "compaction", "input_tokens": 144, "output_tokens": 276 }]
}
```

Both top-level numbers are 0 there, while the work of writing the summary shows up as an entry of type `compaction` in `usage.iterations`, with 144 tokens in and 276 out. To capture the summarization, the metering code should read that entry whenever the response's `stop_reason` is `"compaction"`.